**Storefront and portal compared: the retail example of anthropics/commerce-agents**

Anthropic's anthropics/commerce-agents repository includes a retail demo for a made-up store, ACME, with two surfaces over one catalog: a shopper's storefront and a merchant's portal. Each surface has its own backend class, fixture files (the sample data in `data/`) and port.

| | Storefront | Merchant portal |
|---|---|---|
| Launch command | `python scripts/run_demo.py retail` | `python scripts/run_demo.py retail --merchant` |
| Ports | API 8000, web app 3000 | API 8000, web app 3100 |
| Backend | `MockRetail`, a `StorefrontBackend` in `api/mock_retail.py` | `MockRetailMerchant`, a `MerchantBackend` in `api/mock_merchant.py` |
| Fixtures | `catalog.json`, `users.json`, `orders.json`, `policies.json`, `memory-seed.json` | `merchant_metrics.json`, `merchant_inventory.json`, `merchant_campaigns.json`, `merchant_messages.json` |
| Extra API code | `api/main.py` | `api/merchant.py` |

Running `python scripts/run_demo.py retail --all` brings up both web apps over one API.

The two backends differ in what they add. `api/mock_retail.py` also supplies the price and review summaries on the product page. `MockRetailMerchant` writes applied changes back to the shared catalog, and its `execute_analysis_query` gives the analysis delegate a read-only SQLite view of the same state.

The extra modules differ as well. In `api/main.py` are the storefront's file-backed memory store at `data/.memory-store.json`, the product-detail enrichment and the add-to-cart button route. In `api/merchant.py` are the KPI trends and insight cards for the portal overview.

Four sample products come with options: a mattress by size, a pillowcase set by size and color, a tinted moisturizer by shade, and a weighted blanket by weight. The catalog authors their variants compactly, and `demo_common` derives the rest, as `docs/backends.md` describes.